**Task, abort controller or context: cancelling a session container**

Each language cancels a per-session worker for self-hosted Claude Managed Agents (beta) with its native mechanism, which lets a stopped container still upload memory changes. Go uses a context from `signal.NotifyContext(ctx, os.Interrupt, syscall.SIGTERM)`. Python runs `handle_item()` through `asyncio.create_task`, hooks `loop.add_signal_handler(signum, task.cancel)` for SIGINT and SIGTERM, and awaits the task under `contextlib.suppress(asyncio.CancelledError)`. TypeScript aborts a controller whose signal went to `EnvironmentWorker` as the `signal` option:

```typescript
const controller = new AbortController();
process.once("SIGTERM", () => controller.abort());
process.once("SIGINT", () => controller.abort());
await new EnvironmentWorker({ client, workdir: "/workspace", signal: controller.signal }).handleItem();
```